Structured outputs and strict tool use, which involve sending a schema with a Claude API request, have an exception for refusal fallback. Fallback normally resends a request to another model when a safety classifier declines it. In some cases, though, a request with a schema gets the refusal and no fallback attempt is made, so the caller receives `stop_reason: "refusal"`.